**Code review: download handling in a TypeScript browser agent**

The change uses the beta browser toolset in Anthropic's TypeScript SDK. `MyBrowser` is the team's driver and implements `file_upload`, `makeConfirm()` returns the approval callable that `file_upload` requires, and `urlPolicy` vets `navigate` URLs. As submitted, `downloadDir` was `"/task/uploads/out"`.

**Blocking: the directories overlap.** The file policy raises a configuration error when the download directory equals an upload root, sits within one, or contains one. Use sibling directories:

```typescript
import { BetaNodeFilePolicy } from "@anthropic-ai/sdk/helpers/beta/toolsets/node";

const browser = new MyBrowser(backend, {
  configs: { file_upload: { enabled: true } },
  confirm: makeConfirm(),
  urlPolicy,
  filePolicy: new BetaNodeFilePolicy({
    uploadRoots: ["/task/uploads"],
    downloadDir: "/task/downloads",
    exposeDownloadPaths: false
  })
});
```

Please also confirm that no symlink merges or nests the two directories. The overlap check can overlook a link, so a clean start proves little.

**Blocking: exception text in a state change.** When a download fails, the driver copies the caught exception's message into the `error` field of its `download_failed` state change. That message may include the file path or the URL. Substitute a constant phrase, for example `"download failed"`.

**Deployment request.** Create `/task/downloads` ourselves with mode `0700`, and mount it with `noexec,nosuid,nodev`. Other tools available to Claude, such as a shell or a file tool, must not be able to reach it. A person decides whether a downloaded file is run or read into the conversation.

**Note, no change needed.** With `exposeDownloadPaths: false`, state reports omit a download's `path`. The SDK adds that field only if the flag is true and the file is located inside the download directory.